**Q: "Entire organization" or "Specific users/groups" for the Claude for Microsoft 365 add-in? We use Bedrock direct, and I'd like the assignment to restrict our AWS role as well.**

It won't do that. With Bedrock direct, where the add-in authenticates via Microsoft Entra ID and calls Amazon Bedrock without intermediaries, the assignment in the Microsoft 365 Admin Center does not limit who can use the AWS role. Pick the option by how you configured the add-in. Select "Entire organization" if all users share the same configuration. If you wrote per-user attributes, select "Specific users/groups" and match exactly the people who were configured, because anyone else would open the add-in with no configuration.